Deciding whether to head outside is the use that a Claude marketplace listing suggests for one of its widgets, calling it ideal for that choice. The widget in question presents the current air quality together with the weather in a Claude conversation. It is named Air Quality Index (AQI), and it belongs to the Tomorrow.io Weather MCP App.